**Q: After enabling async tools on Claude Managed Agents, two of my custom tools occasionally overwrite each other's entries in a shared Python dict. Should I go back to running them one at a time inside the stream loop?**

Keep them out of the loop and protect the dict instead. With async tools, calls can be in progress simultaneously, so any state your tools have in common needs a guard, such as a lock:

```python
import threading

cache: dict[str, str] = {}
cache_lock = threading.Lock()

def remember(key: str, value: str) -> None:
    with cache_lock:
        cache[key] = value
```

Moving slow tools back inline would trade one problem for another: while a tool occupies the loop, nobody is reading the event stream. Slow tools belong in the background, for example on a thread, so the loop goes on reading events.